The `container` and `mcp_servers` fields aren't remembered by a Claude API message thread (beta) the way `system` and `tools` are. The API stores neither MCP server URLs, nor MCP authorization tokens, nor the container `id`. Send both fields on every request that uses them, continue requests included. Their contents are still constrained: `mcp_servers` and the `skills` in `container` must match the create request. The exception is each MCP server's authorization token, which can be different from one request to the next.